A bioinformatics researcher trusted her top-level `work` folder in Claude Code weeks ago. Her `-p` pipeline in a subfolder still reports `headersHelper not run`, however many times she reruns it.

The message means Claude Code skipped an MCP server's `headersHelper`, a shell command, because the folder has no saved trust. Accepting the trust dialog for a parent folder doesn't satisfy this check, and neither does a `-p` or SDK session. Two fixes work:

1. Run `claude` in the folder the message names, accept the trust dialog, then run the `-p` or SDK command again.
2. Set the entry in `~/.claude.json` by hand, copying the exact `projects` key the message prints, as in `projects["/Users/you/project"].hasTrustDialogAccepted`.

If the session started in the home directory, an accepted dialog lasts for that session only, so she would work from a trusted project directory.